An IT architect's company uses several AI platforms. Teams are writing reusable instructions and custom tools for one of them, and he worries that this work will be trapped there.

Zapier faced the same question with Claude Cowork. Joe Stych, its Head of Product Marketing, said in Anthropic's Zapier Q&A that the company is prioritizing interoperability because it uses several AI platforms internally. Zapier has organized around Skills (reusable instructions) and MCP Tools as its core units. It stores Skills in local files instead of on Cowork specifically, which Stych said allows easy retrieval, modification and headless use across the organization and across platforms. Zapier also uses Zapier MCP servers, which are client-agnostic and define custom tools the company uses often. Stych's example Skills include PMM homepage concepting, daily Slack summaries and Jira triage.